Holding the necessary rights on the day of submission is not enough for a developer who offers a plugin, MCP server, Skill folder, app, or other software to an Anthropic directory. The developer promises to keep all rights needed both to provide it to users and to grant Anthropic the rights the agreement sets out. A further promise covers information: whatever the developer tells Anthropic will be accurate and current. These representations and warranties are made by the act of submitting, under the Anthropic Software Directory Terms.